A product manager at a recipe app notices that one agent run took longer and cost more than she expected. The agent is built on Claude Managed Agents, and she wants to see what happened during that run before she talks to the engineers.

The place to look is the Console session viewer. Anthropic's changelog entry of August 19, 2026 presents it as the way to see where a session's time and money went. It has three parts:

- a timeline minimap
- a transcript grouped by model request
- an Inspector panel

For the slow run, she can open the session, look over the timeline minimap, and read the transcript one model request at a time. For the spending question, the Inspector panel shows cost, along with raw events, per-tool statistics, and per-thread activity.